WisdomAI, a plugin in the Claude marketplace, handles gaps and corrections through a review process, according to its listing. It proactively identifies where it lacked sufficient context, and it routes proposed changes through expert review and versioning. The stated outcome is that corrections become governed organizational knowledge rather than one-time fixes buried in individual conversations.